To give Claude automated contract review and other in-house legal workflows, a user begins by registering Anthropic's knowledge-work-plugins marketplace:

```
claude plugin marketplace add anthropics/knowledge-work-plugins
```

After that, a second command installs the plugin named `legal` from the marketplace:

```
claude plugin install legal@knowledge-work-plugins
```

Those two commands are the documented installation for the Legal Productivity Plugin.